Elena is about to create the very first Claude Code managed settings for a set of Windows laptops running Claude Desktop. Her only aim is to stop scripts in SSH and WSL HTML previews, so she plans a file with the single key `disableRemotePreviewScripts`.

On a computer that receives no Claude Code managed settings yet, one key isn't enough. Desktop passes its own policy to Claude Code, and once the computer has managed settings, Claude Code ignores that policy unless `parentSettingsBehavior` is `"merge"`. Elena's new settings should contain both:

```json
{
  "disableRemotePreviewScripts": true,
  "parentSettingsBehavior": "merge"
}
```

Windows adds a second side effect. Creating a managed settings file takes WSL sessions away from users until Elena, as administrator, allows them.